A sales enablement manager hears that reps keep hitting the same snag in Claude, rewrite the same prompts every week, and don't know what good use looks like. She has only hallway anecdotes.

A smart report on Claude Enterprise, scoped to the sales team, addresses all three. When the same friction shows up across many sessions, the report names it, and the fix is often a connector or setting an admin can turn on in minutes. The report also identifies patterns the team keeps reinventing and gives a starting prompt to package them as a shared skill. She can point the other reps to sessions that produced a complete pipeline digest or a batch of account briefs so they follow the same pattern.

An Admin, or a delegate assigned that team, creates the report in **Analytics > Smart reports** once an Owner or Primary Owner has turned the feature on.